Some code fits neither of the Claude API's first two authentication cases, which are CLI sign-in on a personal computer and Workload Identity Federation in CI or on a server with an identity provider. If that code reaches Claude through a cloud platform, it presents the credentials of that platform. If it calls the Claude API itself, other methods are available: a Developer API key is one, and for an app on iOS or macOS there is App Attest.